**Q: If a traveler types "two of us" in chat, won't Claude just pass the word "two" along to my reservation function?**

That can happen when the tool is not strict. Suppose your function takes `passengers: int`. Without strict mode, a model such as `claude-opus-5-6` might fill the argument with `passengers: "two"`, or with the string `passengers: "2"`, and neither is an integer.

Add `strict: true` to the tool definition on the Claude API and the response contains `passengers: 2`, a real number that matches the type in your `input_schema`. This feature is called strict tool use. Its type-safety guarantee is tied to the stop reason: it applies when the response stops with `tool_use`, so check that value before passing the arguments to your booking code.